A person who works in the same project on five days of a reporting range is counted once, because the range figure is an exact distinct count over the window instead of a total of per-day numbers. Sending a message qualifies someone, and so does starting a session or routine that makes a request to Claude; a failed or cancelled request qualifies only if its list price exceeds zero. Claude Enterprise organizations find this number as `distinct_user_count` in the beta Get Project Usage response from `GET /v1/organizations/analytics/projects`, called with a `read:analytics` key.